Dressing for an occasion and building an outfit around a single piece are two things a JCrew.com customer can ask for help with. Naming a wedding, a vacation or a holiday party brings recommendations for that event, while picking one item brings suggestions for what completes the look. Both are uses of Style Advisor, the AI stylist J.Crew built with Claude and launched on November 12, 2026.